**Found an Anthropic code sample that does what I need, but it reads an API key. My access is Claude Models on Google Cloud (Anthropic managed). Rewrite it from scratch?**

Only the setup lines change. Samples written for the Claude API create the Claude API client and read an API key. Swap the import and the client constructor for the Google Cloud ones and leave the rest. In Python, with the beta client:

```python
from anthropic import AnthropicGoogleCloud

client = AnthropicGoogleCloud()
```

If the sample is cURL, make three edits. Replace `https://api.anthropic.com` with `https://claude.googleapis.com/v1/projects/{project}/locations/global/workspaces/{workspace}/invoke`, send a Google access token in an `Authorization: Bearer` header in place of `x-api-key`, and supply the workspace ID in that URL, not in an `anthropic-workspace-id` header.